**Finding Anthropic-maintained and role-specific Claude plugins on GitHub**

Plugins that Anthropic itself maintains are kept in the repository anthropics/claude-plugins-official. For knowledge-work plugins specific to a role, the repository is anthropics/knowledge-work-plugins. These two differ from the community-contributed collection for Claude Code and Claude Cowork, and they are the pair listed under "Related" in the README of that deprecated collection, anthropics/claude-plugins-community.